**I have write access, but I opened this pull request from my own fork. Can my approval get the Claude Approvals check to pass?**

Not by itself, when a rule in the policy covers one of the changed files and the repository is outside observe mode. In that case, the **Claude Approvals** check on a fork's pull request can pass only after a maintainer approves, and that maintainer has to be someone other than the person who opened it. A maintainer here means anyone with write access, so ask a colleague who has it.

One way for them to approve for this check is to comment `@claude approve` followed by the commit's full SHA, which a fork's pull request requires, as the comment's only text.